Where Anthropic is the one that sets an organization's IP allowlist, a change to that list can be made only by Anthropic support. An attempt to replace such a list through the Claude API's beta IP Allowlist API, with POST `/v1/organizations/ip_allowlist` (Replace IP Allowlist), is refused with HTTP status 403. The error that signals this case has `error_code: "ip_allowlist_changes_disabled"`.